**Q: I wrote error handling that parses the 401 body from `POST /v1/oauth/token` to log which check rejected our JWT. It logs the same string every time. Is my parser broken?**

Your parser is fine, but the response holds nothing to extract. With Workload Identity Federation (WIF), where a workload trades an identity provider's JWT for a short-lived Anthropic token, a denied exchange returns `401` `authentication_error` with the fixed message `Authentication failed`, whichever check failed. The opacity is deliberate, because distinguishable errors would let a caller probe the configuration of a federation rule. Anthropic records the deny reason in the authentication history in the Claude Console, on the entry for that attempt. Log the status and time of the failure, then read the reason there.